A user profile, for a company offering Enterprise Frontier Safeguards (EFS) on Amazon Bedrock, identifies one end customer to Anthropic. The company, called a platform, serves Claude to its end customers and keeps their user profiles in its own Anthropic organization. Every end customer on EFS also gets a separate Bedrock project in the platform's AWS account, and the platform links that project to the customer's profile. With this link in place, Anthropic can isolate an issue with one end customer from the others.